Training on a customer's data, changing models without notice and disclaiming all liability for AI errors are three things a vendor could do if its agreement has no AI-specific provisions. A company's agreements may have exactly that gap, and the next renewal is worth reviewing for it. This warning is among the gaps Claude flags at the end of the cold-start-interview skill, the setup workflow of the ai-governance-legal plugin in the anthropics/claude-for-legal repository.